**Q: How does the review-reputation skill in Anthropic's Small Business plugin find customer complaints in my inbox? Won't a keyword search drag in a lot of junk?**

It searches the reporting window with a deliberately wide seed list of complaint and praise terms, including refund, cancel, broken, late, never again, took forever, thank you, lifesaver and recommend. The skill accepts the extra matches. Its reasoning is that customers rarely write "disappointed" and instead write "took forever" or "never again." Over-inclusion is cheap, it says, because theme extraction filters the noise, while a narrow keyword list silently loses whole themes. From matching threads, Claude is told to pull the subject line and one or two sentences of the customer's own words, enough to quote verbatim later.